The `request` method of `ZoomS2SAuth`, the token manager class in the Zoom plugin's authentication-flows guide, allows for empty responses because some Zoom REST API endpoints return 204 No Content. The Node.js version checks the status code and returns null before trying to parse JSON:

```javascript
// Some endpoints return 204 No Content
if (response.status === 204) return null;
return response.json();
```

The Python version tests the body instead and returns None when there is no content.